**A brand guidelines document written by Claude**

A brand guidelines document can be an output of working with Claude as well as an input. After a design collaboration, the user asks Claude to write one from the insights shared in the chat. It can cover hex codes and their usage rules, typography specifications and aesthetic principles. The document is then provided as reference in future work with Claude.